A front-end contractor wants a restricted container that can still pull libraries from npm. His first idea is to look up the registry's hostnames and type each one into his list of permitted domains.

The Claude API's beta Create Environment call offers a switch for this. Under `limited` networking in a `cloud` environment, `allow_package_managers` permits outbound access to public package registries such as PyPI and npm, on top of whatever `allowed_hosts` contains. It starts as `false` when an environment is created, and it must be `true` whenever `packages` are specified.

```json
{
  "name": "frontend-tools",
  "config": {
    "type": "cloud",
    "networking": {
      "type": "limited",
      "allow_package_managers": true
    },
    "packages": {"npm": ["typescript"]}
  }
}
```

He sends this body to `POST /v1/environments`. Dropping the flag while keeping the `npm` list would break the requirement.